**Q: New to Claude Code here. I want to change how hard Claude thinks, but I don't know the names of the levels. Do I have to memorize them?**

No, you can pick from a slider. The command you want is `/effort`, which tunes speed versus intelligence. Claude Code 2.1.111 (April 16, 2026) changed it so that calling it with no arguments opened an interactive slider:

```
/effort
```

The arrow keys move between the effort levels, and Enter confirms the one you land on. That same release added the `xhigh` level for Claude Opus 4.7, between `high` and `max`, while other models fell back to `high`.